A progress view for a workflow run in the Claude Managed Agents beta can get the run's declared phases at the moment the run is created. Provided the agent has dynamic workflows turned on, the session's stream carries every `workflow_run.*` event, including the creation event. That event, `workflow_run.created`, gives the run's `workflow_run_id`, its `name` and `description` (C#, Go: `Name`, `Description`), and the declared phases under `phases` (C#, Go: `Phases`).